**Rendering a new run's card without surprises**

A card for a newly started workflow run, one execution of an agent's multi-agent program in the Claude Managed Agents beta, should tolerate three things. The list of declared stages may have no entries, though it is never absent. A run or stage may have a `null` description. The title may be server-assigned, or it may be model-written text echoing your request, as the other labels are. The ID, `name`, `description`, and `phases` (each with `id`, `name`, `description`) all come from `workflow_run.created`.